Writers upload whole screenplays to a script-notes tool on Claude Fable 5.2, and the conversation is cached. The developer wants "comment only on dialogue" to apply to a single answer, but worries that a vanishing instruction will force the full script to be processed again.

A turn-scoped system message (`clear_at: "next_user_message"`, Messages API beta `mid-conversation-system-clear-at-2026-08-21`) avoids that. When the writer's next message arrives, the instruction stops rendering but stays in `messages`. A `cache_control` breakpoint on the turn it followed still matches on that request, as does any earlier breakpoint.

Suppose the order is: writer's question (breakpoint on its last block), the turn-scoped instruction, Claude's answer, the writer's new message. With the breakpoint on that question, the only earlier content reprocessed is Claude's single answer between the cleared instruction and the new message. The breakpoint cannot sit on the instruction itself, since `cache_control` is rejected there.